**Do unanswered Claude Enterprise invites use up seats?**

*I sent a batch of invites through the Admin API, and several people never accepted. I thought a seat only counted once someone actually joined.*

That depends on the plan. If your Claude Enterprise plan has a finite seat pool, an invite in the `pending` state, meaning nobody has accepted it yet, is already holding a seat. The seat comes back in either of two ways: you withdraw the invite, or it expires.

To reclaim seats sooner, list your invites and withdraw the stale `pending` ones. Listing needs the `read:members` scope on your Enterprise Admin API key, and withdrawing needs `write:members`. Plans that have no seat pool work differently, since invites on them consume nothing.